**Q: I'm new to this and frameworks scare me a little. Someone told me the Building blocks code-along in `anthropics/cwc-workshops` is just plain Python scripts I can run one at a time. Is that true?**

Yes, that is accurate. Each of the six Building blocks programs is a single Python file written against the plain Messages API. There is no framework, and nothing needs setting up beyond the SDK. Every step stands alone, so you can skip to the next file whenever you like.

The routine is identical for all six:

1. Run the file.
2. Read what it printed, using the README's "Watch for" notes.
3. Change the one line marked `CHANGE ME` near the top.
4. Run it again.